**Briefing for the app owner who is asked to review pilot grades**

You own a Claude-powered app, and its eval is being built with the `/claude-api build-eval` workflow. Before the eval runs in full, you approve its grading method. A handful of cases, five for example, have been graded and rendered into `report.html`. Your job is to open that file and set each grade against the one you would have given. If you were sent only a chat summary, ask for the report.

Your reading matters because a rubric, the criteria a judge model applies, can look reasonable on paper and still reward the wrong thing. Watching what it does to real outputs is the only way to find out.

How you read depends on which report you received:

- **Full viewer.** Go to the Transcripts tab and click into each case. You should find the system prompt, each tool call and its result, and the model's response, next to the grade and the judge's reasoning. Case artifacts such as images or plots appear there when the `attachments` slots have been filled.
- **Lite report.** Follow the link on a per-case row to its trace file, and read the exchange for two or three cases. Artifact paths should have reached you separately, in the handover message.

While reading, watch for three weaknesses in the criteria themselves. A criterion may be too literal, banning Wikipedia by name when your real concern is "cites credible sources". Two criteria may be scoring the same underlying quality, so that it counts twice. A criterion may also assert a checkable fact, such as "the API returns field X", that nobody confirmed. Rubrics are as open to hallucination as other generated text, so have such claims checked against docs or code.